The role-matched plugin and tools chosen during Claude Cowork setup are not the limit of what a user can have. Anyone curious about other plugins (bundles of skills, connectors, and slash commands for a role) can browse the full set in Cowork. Someone who needs Cowork connected to one more service can add that connector by opening Customize in the sidebar.